An internal rule at a furniture maker says that production code should avoid beta features. The Java tool that uploads assembly instructions for Claude has been listed as an exception, because every upload request carries `files-api-2025-04-14`.

That exception can be retired. The Claude Files API, the part of Claude Platform that stores uploaded files for messages to reference, is out of beta, and Java code no longer needs the `files-api-2025-04-14` beta header. Older code that sends it can move to `client.files()` with no beta header, provided the Java SDK is 2.56.0 or later.

```java
import com.anthropic.models.files.FileMetadata;
import com.anthropic.models.files.FileUploadParams;
import java.nio.file.Paths;

FileMetadata meta = client.files().upload(
    FileUploadParams.builder()
        .file(Paths.get("/path/to/instructions.pdf"))
        .build());
```

One behaviour depends on the header: requests that send it get a file's expiry back only when one is set. With no header, `meta.expiresAt()` is an empty `Optional` for a file with no expiry.